**"Avoid over-engineering": the lead instruction for Claude Opus 4.5 and 4.6**

"Avoid over-engineering" opens Anthropic's sample prompt for a known habit of Claude Opus 4.5 and Claude Opus 4.6, which tend to add extra files, unnecessary abstractions, or flexibility nobody requested. The opening reads:

```text
Avoid over-engineering. Only make changes that are directly requested or clearly
necessary. Keep solutions simple and focused:
```

Four labeled rules follow it: Scope, Documentation, Defensive coding, and Abstractions. Add guidance like this if the behavior shows up in your results.